Partner information at one company lives in Crossbeam, and the revenue operations manager has noticed that the sales team rarely sees it while doing daily work. He wants that knowledge to show up where reps plan deals, research accounts and write emails.

Crossbeam Skills, a plugin in the Claude marketplace, is aimed at that gap. According to its listing, it brings three kinds of information from Crossbeam into revenue workflows: partner overlap, co-sell context and ecosystem signals. The listing names five workflows that receive this information: co-sell plays, ecosystem-qualified prospecting, account briefs, pipeline prioritization and partner outreach. For the manager, the next step is to compare those five against his team's routine. A rep preparing an account brief or a sales leader prioritizing pipeline is doing work that the plugin covers by name.